The comparison table in the brief from the estate-and-tax-brief skill, part of Anthropic's Claude for Financial Advisors plugin, has one row per account or position. Its four column headings appear in this order: **Account / Position**, **Intended per plan**, **Actual titling / beneficiary**, **Match?**. The headings are kept as written with nothing between them, and anything extra, whether a value or a note, goes after Match?. The fixed layout lets an advisor scan the table at a glance across households.